Supermetrics Marketing Analytics, a marketing plugin offered in the Claude marketplace, includes dashboard sharing among the features on its listing. The listing puts it as "Share Claude-generated live dashboards," meaning that users can pass along live dashboards that Claude has generated. Two of the plugin's listed tools have dashboards in their names: `manage_dashboards` and `get_dashboards`.